**Q: My script sends one tool result back to Claude and then prints the reply as the final answer. Sometimes that reply is just another tool request. What's the right structure?**

Use a loop keyed on `stop_reason`. While it equals `"tool_use"`, Claude is still requesting tools, so run them and send a follow-up request. Start the history list with the original user message. This Anthropic Python SDK sketch for Claude Sonnet 5.5 assumes `response` is the first reply, `tools` is your tool list, and `run_tool` is your own dispatch function:

```python
full_conversation = [user_message]

while response.stop_reason == "tool_use":
    full_conversation.append({"role": "assistant", "content": response.content})
    tool_results = [
        {
            "type": "tool_result",
            "tool_use_id": block.id,
            "content": json.dumps(run_tool(block)),
        }
        for block in response.content
        if block.type == "tool_use"
    ]
    full_conversation.append({"role": "user", "content": tool_results})
    response = client.messages.create(
        model="claude-sonnet-5-5",
        max_tokens=16000,
        thinking={"type": "adaptive", "display": "summarized"},
        output_config={"effort": "xhigh"},
        tools=tools,
        messages=full_conversation,
    )
```

The loop ends once Claude stops requesting tools.